A property management company built a tenant assistant that files repair tickets with a slow vendor system. Each time it files one, the assistant goes silent for minutes, and tenants who ask a follow-up question get nothing back until the vendor system returns.

Async tools in Claude Managed Agents address this symptom. Managed Agents is in beta, under the beta header `managed-agents-2026-04-01`. With async tools on, the agent can keep working and respond to messages while its tool calls run, so a tenant's question doesn't have to wait for the ticket. The agent makes those calls from short scripts that it writes.

The developer has two jobs. First, set `async_tools` to `{"type": "enabled"}` when creating the session. Second, have the client answer each tool call when that call's event arrives on the session's event stream.